Which files a variant directory should hold in a `/claude-api build-eval` eval depends on whether it is the baseline. Scores and transcripts are required everywhere, so `baseline`, `v1` and later directories each contain `results.jsonl` and `traces/<id>_rep<k>.json`. Files that describe an edit apply only to `v1` onward: `change.md`, `change.patch` and the `<name>.before.<ext>` plus `<name>.<ext>` snapshot pairs. Leaving out `summary.json` is permitted. These scopes make up the report builder's per-variant contract for Claude app evals.